Server-to-Server (S2S) OAuth and the Chatbot flow give a Zoom app account-wide access, according to the OAuth flows guide of the Zoom plugin in Anthropic's knowledge-work-plugins repository. User OAuth and Device Flow differ: their access is per-user. The two account-wide flows are also the ones that need no user interaction, and the two per-user flows are the ones in which a user authorizes the app.